The `find-discussions` command in the partner-built Slack plugin, part of Anthropic's knowledge-work-plugins repository, ends with two rules about how much to return. Output is limited to the top 5-10 most relevant discussions, with the stated aim of keeping results manageable. For the opposite case, when the search finds no results, Claude is told to suggest alternative search terms or broader queries that the user could try.